**Composite score: quality minus a penalty for latency and cost. Good idea for ranking prompt variants of a Claude app?**

Keep them apart instead. Latency, cost and output tokens are side-channel metrics, meaning measurements taken alongside the quality grade. Pick the ones you care about, record them on every case in the eval, and show each as its own column next to the quality score. Don't fold them into it. This holds whichever method grades quality, whether a programmatic check, a pairwise judge, a rubric or a human. With separate columns you can see that one variant answers better but runs slower. A blended number would move for either reason and wouldn't tell you which one changed.